A freelance marketing consultant has heard about automated briefings and ad audits, but a demo on another company's data is not enough for her. She needs to know how to link her own tools, set jobs to run on a timer, and make the whole thing work with her own logins.

Anthropic's on-demand webinar "How Anthropic's marketing team uses Claude Cowork" lists this among the things viewers will learn. Besides the demos, it offers practical answers on connectors, on scheduling, and on getting similar Claude Cowork workflows running on viewers' own accounts. The workflows in question are the three that Austin Lau of Anthropic's growth team demos: a scheduled morning briefing, a Google Ads search term audit, and a live reporting dashboard.